A Claude API request can name an MCP server in two places: the `mcp_servers` field and an `mcp_tool_use` block. If the model rejects a name found in either place, give the server a new name in every spot where the request mentions it and send the request again. The beta reference assigns this failure status 400, the code `mcp_server_name_invalid`, and the details object `BetaMCPServerNameInvalidErrorDetails`.